A financial planner gets a call from a client who has been quoted a price for Anthropic shares by a firm named Unicorns Exchange. The client asks whether Anthropic has said anything about this particular seller.

It has. In a Claude Help Center article titled "Unauthorized Anthropic stock sales and investment scams," originally published February 11, 2026, Anthropic names Unicorns Exchange as a firm that is not authorized to buy or sell Anthropic shares. Any sale or transfer of Anthropic stock, or of any interest in it, offered by a firm on that list is void and will not be recognized on Anthropic's books and records. The planner can tell the client that the listing covers selling shares to the firm as well as buying from it. Anthropic updates the list periodically.